**Automating the first five minutes of an incident**

When a production alert fires, the opening work is to look into the alert, compare metrics against recent deploys and follow the relevant runbook. Anthropic's `agent-sdk-workshop` repository has a hands-on exercise for building an on-call assistant that handles those first five minutes automatically. That breakout is called the SRE / Incident Response Agent, and it is found under `02-breakouts/sre-agent`.